**Many customers, one agent, different memories**

A writing assistant has a thousand users with different formatting preferences. Building a thousand agent configurations is unnecessary in Claude Managed Agents, because what the agent remembers can vary while its configuration is shared. The same holds when a product is organized by team or by project. It also helps when timelines differ, for instance when notes must last beyond one session or be archived independently of everything else. In all these cases, give each user, team, project, or lifecycle a dedicated memory store, the beta feature for persistent agent memory.